**A network share that Claude Code once accepted is now refused**

A reachable network path used to be accepted as a Claude Code working directory. If `/add-dir` now answers that the same path "is a network path, which cannot be added as a working directory", the difference can be the installed version. Current behavior is to refuse network paths with no lookup, and the earlier acceptance applied only to versions before v2.1.257.